An onboarding checklist at a drone-survey firm says to log in with the command-line tool first. The firm reaches Claude through AWS, and a new engineer preparing a flight-report agent wonders whether that step applies to her.

It is replaced. To use the `ant` CLI for Claude Managed Agents on Claude Platform on AWS, she sets two environment variables in place of running `ant auth login`:

```sh
export AWS_REGION=<region>
export ANTHROPIC_AWS_WORKSPACE_ID=<workspace-id>
```

She can then preview and sync the agent's files with `ant apply`, provided that `ant --version` shows 2.18.0 or later.

The checklist needs a separate branch if the firm ever uses Claude Models on Google Cloud (Anthropic managed). That platform calls for the latest `ant` and has its own setup steps, which likewise take the place of `ant auth login`.